An Owner has to switch the feature on before people on a Claude Enterprise plan can install artifacts as desktop apps, because it starts off there. Claude Team plans have the opposite default: the feature starts on, with the exception of some organizations that begin with it off. These settings, from Anthropic's changelog entry of November 24, 2026, govern the beta Claude Desktop feature that a user reaches by selecting "Install as app" in an artifact's menu.